When a personal Claude account contains more data than a migration to a Team or Enterprise organization can move, the migration screen tells the user, and the choice to carry work across, "Bring what you can," doesn't appear. The user may simply keep the personal account and the organization account side by side. "Start fresh" remains on offer, yet it is no substitute for a move: no content goes to the organization, and the decision can't be undone.